Eno.vn, a Claude Code plugin for the Vietnamese marketplace of the same name, lists five kinds of task it can carry out. It finds listings to buy or rent, posts and edits listings, syncs a catalogue, reads views, leads and ad results, and manages webhooks. Each of these runs on eno.vn through the site's hosted MCP server.